Files and instructions already set up in a Claude chat project can be carried into a new classic project in Claude Cowork. The user finds the chat project through the "Search projects in Chat…" field, gives the Cowork project a name, picks a location for it on the computer, and clicks "Create", which performs the transfer. Chat projects come over one at a time, as there is no bulk upload. The creation option that does this is "Import from project".